# The Context Window in Claude Code

Claude Code calls Claude's working memory *context*. The *context window* is the amount of room that memory has. The room is finite, so using it carefully is part of working well in Claude Code.

## What occupies the window

Nearly everything that happens in a session adds to the total:

- each prompt or message you send,
- each file Claude reads,
- each command or tool call Claude runs,
- each result that comes back from a tool call.

A single request can therefore cost more than its own words. If you ask Claude to fix a failing test, and Claude opens three files and runs a command, then the request, the three files, the command and its output all sit in the window together.

## What happens near the limit

As a session gets close to the limit, Claude Code compacts the context automatically. *Compaction* frees space in two ways: it condenses the important details into a summary, and it drops tool call results that are not needed. The process has a cost, because details can be lost along the way.

## Seeing where you stand

The state of the window is visible at any point through one command:

```
/context
```

Its output has three parts. You get a high-level overview of the context size, the categories that are consuming the most space, and a visual graphic that shows how the usage breaks down.